**Four server jobs for a chat on a Managed Agents session**

Opening or resuming a session, relaying its live events, sending a message and stopping a turn each get one route in this Next.js chat on Claude Managed Agents. The first job falls to `/api/session`, which looks up the cookie's session or creates one and hands back the event log. Relaying the SSE tail is `/api/stream`, a single `user.message` goes through `/api/chat`, and `user.interrupt` goes through `/api/interrupt`. The app is Anthropic's road trip planner quickstart, which needs version 1.0.0 or later of `@anthropic-ai/sdk`.